**Q: Quickest way to install Anthropic's CLI on a Mac or a Linux box?**

The CLI is called `ant`. The curl installer works on macOS, Linux, and Windows Subsystem for Linux (WSL):

```bash
curl -fsSL https://platform.claude.com/install/ant.sh | sh
```

On macOS, Homebrew is an alternative, using Anthropic's tap:

```bash
brew install anthropics/tap/ant
```

Either method is enough by itself, so pick one. Mac users can choose between the two, while on Linux or WSL the curl command is the one to reach for. Once `ant` is installed, `ant auth login` signs you in, which is the recommended authentication for local development with the Claude Managed Agents beta on the Claude API.